A community orchestra plans to stream its spring concert. The volunteer who runs the website has three chores: put a video window on the concert page, arrange the broadcast for the right evening, and report viewing figures to the board afterward. He asks whether one tool can help with all three.

With a Brightcove account, the Brightcove MCP server does. This server connects Claude to a user's Brightcove account, and its listing in the Claude marketplace names each capability he needs. Users can create and configure players and embeds, create and manage live jobs and schedules, and query video and account analytics.

He would ask Claude in plain language to configure a player and its embed, then to create the live job and its schedule. After the concert, he could ask for the video's analytics. His Brightcove account must have the MCP server enabled first.